An outreach coordinator works with shop employees who speak several different languages. Before citing a peer's voice survey as a model, she wants to know which languages were actually checked and which are only possible in principle.

For AIKKA, the smartphone voice survey tool built by the community lender Pacific Community Ventures (PCV), those are two separate statements. The underlying technology supports a broad range of languages. PCV's own testing, however, confirmed accuracy specifically in four: English, Spanish, Hindi and Punjabi.

Language matters in AIKKA because clients speak their answers in their native language, an engine transcribes them, and Claude tags the transcripts for sentiment, emotion and theme. The coordinator can cite PCV's confirmed accuracy for those four languages, while PCV's stated confirmation does not extend to any other.